Five agents running in parallel do the GitHub searching when Claude hunts for duplicate issues in the anthropics/claude-code repository, and they are meant to use diverse keywords and search approaches. Before they are launched, a single agent views the issue and hands back a summary. Both actions come after a first check on whether the issue should be deduped at all. They are steps 2 and 3 of the dedupe command at `.claude/commands/dedupe.md`.